Large assignments benefit from being split into parts and from having enough time to finish. For paid-plan users of Claude Cowork, neither a conversation timeout nor a context limit interrupts a task that runs for an extended period. Claude also divides a complicated job into smaller pieces and manages them as workstreams running in parallel. These two Cowork capabilities are known as long-running tasks and sub-agent coordination.